**Q: What shows up first in a Claude Code prompt audit? And will it tell me to strip out thinking keywords?**

The audit runs with `/doctor prompt-audit` (also `/checkup prompt-audit`), added in Claude Code 2.1.283 on September 25, 2026, to check CLAUDE.md files, skills, agents and commands for prompting patterns written for older models.

```
/doctor prompt-audit
```

That release also improved how `prompt-audit` handled Claude Code configuration. Three kinds of findings led the report: stale paths, stale commands, and instruction files that contradict each other. As for thinking keywords, the ones that Claude Code documents were kept rather than removed.